Ikenna works on a product that processes media from video calls as they happen. His team uses a Zoom real-time media app alongside each call, and he has to change that app's status for one particular call from the server.

The feature is Realtime Media Streams, abbreviated RTMS. The Zoom Video SDK API has one operation for updating the RTMS app status of a session, and the Zoom plugin's Video SDK API reference lists it under the Sessions tag:

```
PATCH /videosdk/sessions/{sessionId}/rtms_app/status
```

Its operation ID is `updateSessionRtmsAppStatus`. The path segment is `rtms_app`, with an underscore, and the method is PATCH. It is a separate call from `PUT /videosdk/sessions/{sessionId}/status`, which updates the status of the session itself. Because the reference says scopes are defined per operation, Ikenna should check this operation's Zoom API Hub page for its exact scopes before implementing it.